**Filling values into a query, and the empty value that will not go**

A backend developer builds an order lookup where the start date changes on every call. One field sometimes needs to be empty, and he wonders how to send that.

In the Amazon Redshift Data API, values go in `Parameters`, an array of name and value pairs that the SQL references with a colon. The redshift-api skill reference in Anthropic's claude-tag-plugins repository shows the shape:

```json
"Parameters": [
  {"name": "start", "value": "2024-01-01"},
  {"name": "limit", "value": "100"}
]
```

The SQL then uses `:start` and `:limit`. Every value is a string, even `"100"`, and Redshift casts it to the column's type. Names are case-sensitive and must match `[0-9a-zA-Z_]+`, so `:Start` differs from `:start`, and a hyphen is not allowed.

NULL cannot be passed as a parameter. For the empty field, the developer writes a literal `NULL` in the SQL itself.